**Why a chat can't be shared in a Claude Team or Enterprise organization**

A user may be unable to share a Claude chat that used a connector (a link to an outside service) or that involves synced content. The same restriction covers all chats inside a project containing synced content. On Team and Enterprise plans, this happens when the organization has switched off the setting named "Share chats that use connectors."